**Replying to a custom tool call right away**

The earliest point to return a result for an allowed custom tool call in Claude Managed Agents (beta) is the arrival of its `agent.custom_tool_use` event. No idle event has to come first. If the session doesn't use async tools, expect one regardless, and let your client skip it. That event is `session.status_idle` with the stop reason `requires_action`, which normally means a call is outstanding and the session has run out of other work; its `stop_reason.event_ids` field holds the IDs of those calls.